# Welcome Memo: Your First Day in Our Managed Agents Repo

Our Claude Managed Agents (beta) resources live in version control as files, and Anthropic's `ant` CLI pushes them to the Claude API with `ant apply`. That is the recommended flow for agents, environments, skills, memory stores, vaults and deployments.

**Check your tooling first.** `ant --version` must show 2.18.0 or later. On earlier versions, some agents and deployments can be refused.

**Find your way around.**

```
agents/summarizer.md
environments/cloud.yaml
skills/pr-summary/SKILL.md
memory_stores/notes.yaml
vaults/team.yaml
deployments/nightly.md
claude-lock.json
```

Each path is one resource, apart from the lock file. A skill is the one resource that is a whole directory, with `SKILL.md` at its root. `claude-lock.json` is generated by `ant apply` and committed with everything else.

**Keep secrets out of `vaults/`.** The file `vaults/team.yaml` has a `display_name`, may have metadata, and has nothing more. It describes the vault as a container. A credential never belongs in it.

**Look before you change anything.** This command is safe to run now, since it prints the plan with every field and modifies nothing:

```sh
ant apply --dry-run -v agents/summarizer.md environments/cloud.yaml
```

Dropping `--dry-run -v` prints the plan and then waits for (y)es, (n)o or (d)etails, a prompt that needs a terminal. Plain `ant apply`, with no file names, reconciles all files already tracked in `claude-lock.json`.

**Name your files.** Pass the paths you edited rather than `.`, because a directory is walked to any depth and everything that looks like a resource gets applied.